**A cut-off response with a pending server call**

Should an async tool loop resend a response that ran out of output tokens while a server tool or MCP connector call in it had no result yet? On the Claude Messages API, it shouldn't: the loop builds the next request without that response in `messages`. The rule is broader than token limits. It applies whenever such an unfinished call comes with a `stop_reason` other than `pause_turn` or `tool_use`, and `max_tokens` is just one of those other values.